**I assumed the AI governance, product counsel and privacy plugins in claude-for-legal each work in their own silo and never refer to one another. Is that right?**

No. Anthropic's claude-for-legal repository designs those three plugins to work together, and the AI Governance plugin's README calls the arrangement a "plugin triangle", with AI governance as the third leg alongside product counsel and privacy. The handoff between them is explicit: when one plugin sees that another is needed, it flags that and states what question to answer in the other plugin. For instance, product counsel points a launch with an AI component toward the AI governance commands, and AI governance points data protection issues toward the privacy plugin, if it is installed.